A mobile developer named Tobiah has chatted with Claude for months but has never called it from code. He has three questions written on a sticky note: what the developer offering actually is, how to send a request from a program, and which model to pick.

Those questions match the opening part of Claude Platform 101, a Claude Academy course. That part carries the title "What is the Claude Platform?" and holds three lessons:

1. "What is the Claude Platform?"
2. "Your first API call"
3. "Choosing the right model"

The first lesson shares its name with the part itself. Tobiah can open Claude Platform 101 in Claude Academy and take these three lessons in the listed order, one for each line on his note. They come before the course's later parts on agents.